**Q: My Claude Fable 5.1 loop adds the same reminder after every batch of tool results. Forty turns in, there are forty copies in `messages`. Surely I'm paying input tokens for all of them?**

You aren't, provided each copy is a turn-scoped system message: `role: "system"` with `clear_at: "next_user_message"`, sent under the beta header `mid-conversation-system-clear-at-2026-08-21`. The Claude API clears a copy once a later user message exists. A cleared copy still sits in your array, but the model doesn't see it and it costs no input tokens.

Keep appending a fresh copy each turn and leave the older ones in place, unchanged. Removing or rewriting them would count as editing earlier turns, which invalidates the thinking blocks that came after them.